**How did Anthropic actually test whether old prompt habits matter when switching models?**

Anthropic tested a migration from Opus 4.8 to Opus 5.5 on a customer support benchmark. Starting from a clean prompt, it planted one anti-pattern (a harmful leftover instruction or setting) at a time: a retired thinking setting, a pair of contradictory refund rules, a manual scratchpad, "verify twice", "be maximally thorough", and a mandatory six-step procedure. That produced six legacy prompts. Each prompt was run three ways: on Opus 4.8, on Opus 5.5 with only the model ID changed, and on Opus 5.5 after running `/claude-api prompt-audit` once per prompt. That command belongs to the claude-api skill in Claude Code and checks prompts for such anti-patterns.